**Keeping a record of finished work in a shrinking context**

An agent working through a queue of tasks in one conversation may still need to know what it concluded on earlier ones after its history is cut down. Dropping old material, as tool use clearing does on the Claude API, leaves only placeholders where tool results were. Summarizing it leaves a condensed version of the completed work in context. The beta feature that summarizes is server-side compaction, and like tool use clearing it activates when accumulated results carry the history past its trigger.